Anthropic's guide "Building Effective AI Agents: Architecture Patterns and Implementation Frameworks" covers three areas. The first is real-world use cases for AI agents. The second is architecture patterns, which range from single agents to multi-agent orchestration, meaning the coordination of several agents. The third is a decision framework that helps a reader match the right pattern to a particular use case.